Agent messages, tool calls and status changes are different event variants in a Claude Managed Agents session. To read the id across variants, Java code goes through the event's raw JSON: convert it to a map, look up the key `"id"`, and turn the value into a string. The accessor for that raw value in the Anthropic Java SDK (beta API) is `_json()`.

```java
for (var past : client.beta().sessions().events().list(session.id()).autoPager()) {
    Optional<Map<String, JsonValue>> obj = past._json().orElseThrow().asObject();
    System.out.println(obj.orElseThrow().get("id").asStringOrThrow());
}
```

Streamed live events yield their ids through the identical chain.